**Q: Beyond hitting publish, what extras come with the Antwork plugin for Claude?**

Antwork, a social-media plugin in the Claude marketplace, adds a set of skills and 5 audit agents. Its listing says the skills cover content calendars, repurposing one piece across platforms, campaigns, post ideas, variations on what went viral, brand voice, analytics and audits. So the same plugin that schedules and publishes posts also has skills for planning a calendar, reworking a single piece for several networks, or reviewing how an account is doing. The 5 audit agents come in addition to those skills.